# Design note: extending Claude Code beyond a single session

A team that uses Claude Code, Anthropic's agentic coding tool, wants to automate more of its work. This note matches each of the team's requirements to a mechanism.

**Requirement 1: fit into existing scripts.** The Claude Code CLI is composable and follows the Unix philosophy. With `claude -p`, we can pipe input into it, run it in CI, or chain it with other tools. Log analysis takes one line:

```bash
tail -200 app.log | claude -p "Slack me if you see any anomalies"
```

**Requirement 2: reach information outside the repository.** The Model Context Protocol (MCP) is an open standard for connecting AI tools to external data sources. Through MCP, Claude Code can read design docs in Google Drive, update tickets in Jira, pull data from Slack, or use our own custom tooling.

**Requirement 3: split one large task.** Claude Code can spawn multiple Claude Code agents that work on different parts of the task at the same time. A lead agent coordinates the work, assigns the subtasks, and merges the results.

**Requirement 4: supervise several sessions.** Background agents serve this purpose. They run several full sessions in parallel, and a developer watches them from one screen.

**Requirement 5: own the whole workflow.** For fully custom workflows, the Agent SDK lets us build our own agents powered by Claude Code's tools and capabilities. It gives full control over orchestration, tool access, and permissions.

**Decision.** Scripts use `claude -p`, and external data comes through MCP. Divisible tasks go to a lead agent, while parallel full sessions run as background agents. The Agent SDK is used where we need to define the orchestration and permissions ourselves.